Feed availability differs across European data protection authorities. The authority for EU institutions, the EDPS, has an HTML page with an RSS option, while no public RSS was located for the German federal authority, the BfDI. French decisions, guidance and sanctions may be available from CNIL at `https://www.cnil.fr/en/rss.xml`, though the evidence for that feed comes from third-party indexes and it needs verifying first. These findings, as of May 2026, are in the Regulatory Source Catalog for the reg-feed-watcher skill in Anthropic's regulatory-legal plugin (claude-for-legal).